A consultant auditing a client's Grafana setup wants an inventory of the systems its dashboards pull from. He also finds an old script that looks one up by its display name.

Grafana calls these systems datasources. According to the grafana-api skill reference in Anthropic's claude-tag-plugins repository, `GET /api/datasources` lists all of them and needs datasource read permission. Each entry has `uid`, `name`, `type`, `url` and `isDefault`.

The old script uses the second of these two lookups:

```
GET /api/datasources/uid/{uid}
GET /api/datasources/name/{name}
```

Lookup by name requires the name to be URL-encoded, and the reference marks that path as deprecated, with the `uid/` path preferred. He takes each `uid` from the list response and rewrites the script to call `GET /api/datasources/uid/{uid}`.